Understanding a single assistant in a school-timetabling product means opening four folders, one for each kind of resource. The developer would rather keep everything about one Claude Managed Agents agent side by side.

`ant apply`, the Anthropic CLI command that syncs resource files (`ant` 2.18.0 or later), accepts a one-directory-per-agent layout in addition to folders like `environments/` and `deployments/`:

```
agents/timetable-fixer/agent.md
agents/timetable-fixer/environment.yaml
agents/timetable-fixer/vault.yaml              # contains type: vault
agents/timetable-fixer/deployment-weekly.yaml
```

The agent definition is `agents/<agent-name>/agent.md`, and the environment, vault and `deployment-<name>.yaml` files sit beside it. A file named for its kind alone, such as `agent.md` or `environment.yaml`, takes the directory's name, here `timetable-fixer`. The vault file must contain `type: vault`, because it is outside `vaults/` and a filename never makes a file a vault.